To save round trips, a public library system's developer asks for 500 Slack channels in a single call and hopes to get them alphabetically. The response is a `400`.

Lists in the Claude Tag API (beta, available to Claude Enterprise organizations only) take their page size from `limit`, written `Limit` in C# and Go. It defaults to 20, and a value outside 1–100 returns `400` on every list, so 500 fails and 0 would too. The largest page she can request is 100.

Alphabetical order isn't offered either. Every list arrives newest first by `created_at` (`createdAt` in Java and PHP, `CreatedAt` in C# and Go), and no other order is available. She should fetch all the pages, following the `next_page` cursor until it is `null`, and then sort the combined results in her own code.